Sending three interview invites and leaving the other 37 applicants for later usually means never answering them. Ignored candidates talk, and in a trade in a mid-size town word can reach a person the owner hopes to recruit the following year. Anthropic's hiring-screener skill, in the small-business plugin, judges two weeks without a reply to be more damaging to goodwill than any rejection. Its remedy has Claude write all 40 replies at once, with declines sent when the decision is real rather than held until the role closes.